**Troubleshooting: the Claude apps gateway fails at boot after an update**

*Symptom.* A gateway configuration that used to start now fails at boot on Claude Code 2.1.232 (August 13, 2026).

*Cause 1: an empty group entry.* That release made empty entries in `managed.policies[].match.groups` or `admin.admin_groups` fail at boot. Fill in or remove the empty entry.

*Cause 2: a malformed `email_domain`.* The release began rejecting values that are empty or that contain `@`, whitespace or commas.

| Value | Problem |
|---|---|
| (empty) | empty value |
| `@example.com` | contains `@` |
| `example.com,example.org` | contains a comma |
| `example .com` | contains whitespace |

Before 2.1.232, mistakes of these two kinds passed silently and ended up matching no one or granting admin access.

*Cause 3: a bad key in the `desktop:` overlay.* The overlay carries Desktop settings. It used to take 11 hand-listed keys, and 2.1.232 opened it to every released Desktop setting. Keys are validated at boot against Desktop's own schema, and an unknown or invalid key fails boot. Check each key's spelling and value, and confirm that it is a released Desktop setting.

*A naming change that is not an error.* Administrators reviewing Claude Code settings after the same update may see two unfamiliar marketplace names. Version 2.1.232 began accepting `additionalMarketplaces` as a friendlier alias for `extraKnownMarketplaces`, and `allowedMarketplaces` as an alias for `strictKnownMarketplaces`.